Midway through June, the operations lead of a marketing agency asks who has spent the most on Claude Enterprise so far this month. The developer would like a ranked list without summing and sorting records by hand.

The cost endpoint of the Usage and Cost Analytics API provides it. Set `starting_at` to the start of the month, restrict the results to users, and group by actor, meaning the member who incurred the spend. In the Python SDK's `client.beta` namespace:

```python
client = anthropic.Anthropic()

cost_rows = client.beta.organization.analytics.cost.list(
    starting_at="2026-06-01T00:00:00Z",
    actor_types=["user_actor"],
    group_by=["actor"],
    limit=1000,
)
```

The result has one row per member, with the highest spend first by default, so the top rows answer the question. The Admin API key needs the `read:analytics` scope. To cover the whole agency, go through every page.